`content`, inside a `web_search_tool_result` block from the Claude API's web search tool, takes one of three shapes, and the shape reveals the outcome. A list holding `web_search_result` blocks means the search found matches. A list with no items means the search worked and matched nothing, which is not an error. A lone object in place of a list means the search failed; that object has the type `web_search_tool_result_error` and an `error_code`:

```json
{
  "type": "web_search_tool_result",
  "tool_use_id": "srvtoolu_a93jad",
  "content": {
    "type": "web_search_tool_result_error",
    "error_code": "query_too_long"
  }
}
```